A graduate student named Tomás keeps all of his simulation code on a workstation that he set up and looks after himself. He works from a laptop at home and wonders whether Claude Code can operate on the workstation, where the project already sits, while he uses the Claude Desktop app.

The feature for this is the SSH session in the Code tab of Claude Desktop. An SSH session runs Claude Code on a remote machine that the user manages, so in Tomás's case Claude Code runs on the workstation itself. During setup he picks a folder on that remote machine, and he can choose the one that holds his project.

Anthropic notes one condition: Claude Code signs in and runs commands on the remote machine as the user, so SSH sessions are meant for trusted machines.